**Q: New to Claude Code. I tried to change the effort level halfway through a task and it asked whether I was sure. Why the warning?**

On most models, each effort level has a separate prompt cache, the stored copy of already processed context that makes later turns faster and cheaper. Changing effort mid-session means the next request reads your entire conversation history with no cache hits, so Claude Code asks for confirmation first. It does so only while the cache is still warm, meaning it hasn't expired from inactivity.

Some models are exceptions. Fable 5.1 and later, Opus 5.5 and later, Sonnet 5.5 and later, and Haiku 5.5 can keep the cache across an effort change, depending on your setup. Elsewhere, set effort at the start of the session.